Sergei administers Okta for an architecture firm. The platform team asked him to create an app so engineers can sign in to the company's Claude Code gateway, and the form wants the address to send people back to after login. He doesn't want to guess.

For the AWS example deployment of Claude apps gateway, the app is an Okta OpenID Connect (OIDC) web application, and that return address, called the redirect URI, has this form:

```
https://<gateway-host>/oauth/callback
```

Sergei replaces `<gateway-host>` with the gateway's TLS hostname, typically an internal DNS name that points at the load balancer. The path is exactly `/oauth/callback`, over HTTPS. This application is a prerequisite of the walkthrough, so he should get the hostname from the platform team and finish the app before deployment begins.